**Q: What's on the first chart of a claude-tag-oncall time chart?**

Chart 1 is the overview. As Anthropic's claude-tag-oncall plugin specifies it, the overview draws one swimlane per lane, where a lane is one layer of the subject such as the caller, the scheduler or the worker. The swimlanes are ordered outermost first and share an x-axis in absolute time. An "as of" marker sits at the right edge. The overview also carries an on-chart legend, which is an exception to the plugin's general rule of labelling series at their line ends. Its caption names the lanes and states what each colour means.